# Loud Mistakes and Quiet Mistakes in Claude API Web Tool Settings

Configuration errors in Claude's web search and web fetch tools fall into two groups. The API refuses some requests outright. Other mistakes are matters of meaning, where an entry covers something other than what its author intended.

## Mistakes that produce an error

- **A malformed domain.** Entries in `allowed_domains` or `blocked_domains` carry no `http://` or `https://` scheme, and `*` belongs only in the path. `example.com/*/articles` is valid, whereas `*.example.com` and `ex*.com` are not. Invalid formats draw a 400 `invalid_request_error` at request time.
- **A clash with the organization.** Restrictions set in the Claude Console apply together with those in the request. Allowing a domain that the organization blocks returns a `400` that names the conflicting entries.
- **A missing caller setting.** `allowed_callers` controls how a tool can be called. The `_20260209` web tool versions default to the code execution caller alone, while earlier versions default to `["direct"]`. On models lacking programmatic tool calling support, omitting `allowed_callers: ["direct"]` from a `_20260209` tool triggers a validation error.
- **An outdated companion tool.** Beside `_20260209` and later web tools, any code execution version before `code_execution_20260120` is rejected. The tool can simply be dropped, because the API provisions code execution for dynamic filtering itself, in one container that both web tools share.

## Mistakes that need a careful reader

- **Scope.** `example.com` also covers `docs.example.com`. Naming `docs.example.com` excludes both `example.com` and `api.example.com`.
- **Paths.** `example.com/blog` matches `example.com/blog/post-1` in web search. Web fetch looks only at the domain, so an entry with a path never matches a fetch URL.
- **Lookalike letters.** `аmazon.com` spelled with a Cyrillic `а` is not `amazon.com`. Such homographs can bypass a filter, so keep both lists ASCII-only and audit existing entries for non-ASCII characters.